**`client.Organization.TelemetryDestinations.Workspaces.List`**

`client.Organization.TelemetryDestinations.Workspaces.List` lists the workspaces of one telemetry destination in Anthropic's Go SDK. It receives the context, the destination ID, and a query of type `anthropic.OrganizationTelemetryDestinationWorkspaceListParams`. The request is GET /v1/organizations/telemetry_destinations/{destination_id}/workspaces, and the return values are `*pagination.PageCursor[anthropic.TelemetryDestinationWorkspace]` and an error. The string passed after the context identifies the destination, not a workspace.

```go
// query: anthropic.OrganizationTelemetryDestinationWorkspaceListParams
page, err := client.Organization.TelemetryDestinations.Workspaces.List(ctx, destinationID, query)
```